# Questions and answers: what a TypeScript computer toolset driver handles itself

These answers concern the beta computer toolset in Anthropic's TypeScript SDK, where a driver subclasses `BetaAbstractComputerToolset20260801` to operate a desktop for Claude's computer use tool.

**What arithmetic turns Claude's point into a display pixel?**
Multiply by the display dimension, divide by the screenshot dimension and round down, once per axis.

```typescript
import { ToolError } from "@anthropic-ai/sdk/helpers/beta/toolsets";

const SCREENSHOT_SIZE = { width: 1280, height: 720 };
const DISPLAY_SIZE = { width: 2560, height: 1440 };

function toDisplay(coordinate: number[]): [number, number] {
  const [x, y] = coordinate;
  const { width, height } = SCREENSHOT_SIZE;
  if (x < 0 || x >= width || y < 0 || y >= height) {
    throw new ToolError(`[${x}, ${y}] is outside the ${width}x${height} screenshot`);
  }
  return [
    Math.floor((x * DISPLAY_SIZE.width) / width),
    Math.floor((y * DISPLAY_SIZE.height) / height)
  ];
}

toDisplay([640, 360]); // [1280, 720]
```

Going from display to screenshot flips the ratio, as in `Math.floor((x * SCREENSHOT_SIZE.width) / DISPLAY_SIZE.width)`. Python uses `//` for the same rounding.

**Should a point beyond the screenshot be nudged to the nearest edge?**
No. The result would be a click somewhere Claude didn't select. Throw `ToolError` instead; Claude reads its message and can send a corrected call. Python drivers import `ToolError` from `anthropic.tools`.

**Will the SDK shrink a large capture?**
It won't, because it never reads or resizes an image. The API refuses one that is over the model's limits, and that stops the run. Scale `screenshot` and `zoom` images in your own code. Once a request contains more than 20 images, which can happen on a long run, each one faces a stricter limit.

**Which tools take no input fields?**
`screenshot`, `cursor_position`, `left_mouse_down` and `left_mouse_up`.

**Do those still have input types to import?**
Yes. `BetaComputerScreenshotInput` and `BetaComputerCursorPositionInput` are examples. All computer tool input types come from `@anthropic-ai/sdk/resources/beta`, and the Python equivalent is `anthropic.types.beta`.